`3-statement-model`, a command in the financial-analysis plugin of Anthropic's `anthropics/financial-services` GitHub repository, has Claude populate a 3-statement financial model. The command's text spells out which three statements make up that model: the Income Statement, the Balance Sheet and the Cash Flow Statement. They are listed in parentheses, in that order, in the same sentence that tells Claude to load the `3-statement-model` skill.